**Shell command syntax in a skill or command body**

Shell command syntax placed below the frontmatter of a skill or command is one of the conditions for `reach: privileged` in the Claude Enterprise Plugins API, provided the plugin version is not `remote`. Claude Code can execute such a command first and send the text to Claude afterward. Execution happens where the member's session runs, and that place can be the member's own computer. The condition is not limited to literal syntax: text that an argument or a plugin option can turn into a shell command also counts.